**Q: Billing question. Text the API injects about Claude Opus 5.6's writing speed: do I pay for it? And if it's free, I can ignore it in my token math, right?**

Only the first half holds. The note that the API adds to the Claude Opus 5.6 system prompt, which tells the model its approximate writing speed, isn't billed. It still takes up space, though. The note counts toward the context window, and it also counts toward a task budget if you have set one. Include it when you work out how much room a request has.

The note can show up in output as well. Claude Opus 5.6 might mention its speed in a reply, or it might repeat the note itself.